# Troubleshooting: a Managed Agents session finished without the expected output file

**Symptom.** An agent in a Claude Managed Agents (beta) session was asked to write a report, and you can't find it. The session viewer in the Claude Console lets you investigate without code, using the transcript and the Inspector side panel.

**Check what was written.** Open the Inspector's Resources tab, which lists the files that the agent wrote to `/mnt/session/outputs`. The same tab shows mounted files, repositories and memory stores at their container paths, so you can confirm that the inputs were where the agent looked for them. It also shows the memories in each store, what this session changed in them, and which skills are attached to the session's agents.

**Look for failing tools.** The Tools tab covers the tools that the session's agents are configured with and reports call counts, failures and median duration. Select a tool that has failures to list its calls, then jump to one in the transcript.

**Read the call in context.** The transcript groups the conversation by model request and shows each tool call's inputs and result alongside thinking and message text. Filter the events to narrow the view, and copy or download them as JSON if you need them elsewhere.

**Go to the raw record.** The Events tab has every raw event on the current thread in the order the server sent it, and selecting one reveals its JSON. A Deltas view of event deltas is also offered for a message that streamed while the page was open.

**Point a colleague at it.** Add `?event={event_id}` to the session URL so that it opens at that event.